`put-project-data-retention-storage` belongs to the AWS-based storage setup for Enterprise Frontier Safeguards (EFS) on Amazon Bedrock. A platform serving Claude to its own end customers configures EFS storage through AWS rather than following the Claude Platform storage steps. This AWS CLI command saves a bucket and key on each end customer's project, not on the account:

```bash
aws bedrock put-project-data-retention-storage \
  --project-identifier "$PROJECT_ID" \
  --model-provider anthropic \
  --storage-destination customer_managed \
  --storage-configuration "kmsKeyArn=arn:aws:kms:us-east-1:111122223333:key/1234abcd-12ab-34cd-56ef-1234567890ab,s3BucketArn=arn:aws:s3:::amzn-s3-demo-bucket,s3BucketOwner=111122223333" \
  --region us-east-1
```

A `ConflictException` means that Anthropic's approval hasn't reached AWS yet, so retry in a few minutes.